**Q: Two workloads: an offline backlog and a live coding assistant. One needs to be cheap, the other quick. What does Claude Platform offer for each?**

Send the backlog through batch processing. It takes many Messages API requests, processes them asynchronously in one batch, and charges half the standard price. Asynchronous processing fits work where nobody is waiting on an individual reply.

For the live assistant, consider fast mode, which delivers up to 2.5 times more output tokens per second. It comes with two conditions: it works on supported models only, and it is billed at premium pricing. Also note the words "up to", since 2.5 times is a ceiling. The two features trade in opposite directions, with batch processing lowering the price and fast mode raising output speed.